Every few months someone on a smart-home assistant team reopens the same argument. A device connector re-lists its tools mid-chat, and Claude Opus 5.5 loses reasoning afterward, because preserved thinking ties each `thinking` block to the `tools` and messages sent before it. Without the `inline-tools-2026-09-15` beta, this edit has no natural append-only form, so the deliverable is a decision instead of a code change.

A preserved-thinking migration records such a cause as "measured and decided". The entry states what was measured, the cost of keeping the edit, and the setting chosen: `"error"`, which fails the request loudly, or `"drop_block"`, which drops the reasoning and keeps serving. The team sets it explicitly and logs `input_transformations` or the 400s. `"error"` must never go to production while a measured-but-unfixed cause remains, so this assistant uses `"drop_block"`.